**A resumed Claude Code teammate came back without its subagent definition**

Sending a message to a stopped agent team teammate makes Claude Code resume it, but the resumed teammate may lack the subagent definition it was spawned from. To find out whether that happened, read the sending agent's tool result. Below the resume report, Claude Code adds a notice that begins `Its agent definition was not restored` and goes on to explain why. The stated reason tells you what to fix; for example, it may say that the folder the definition file came from is not trusted.